Near-frontier performance from a Haiku model was the claim Anthropic made for a release on October 15, 2025. The model was presented as a fit for cost-sensitive deployments needing strong reasoning, for high-volume processing, and for real-time applications. When it shipped, no Haiku model from Anthropic was described as faster or more intelligent. That model was Claude Haiku 4.5.